Passing `thinking={"type": "adaptive"}` in a Claude Messages API request turns on adaptive thinking, in which Claude determines for that request whether to think and for how long. The value is identical for every model that supports the feature. Some of those models think by default and others think only when asked, and this one setting covers both groups. In the Anthropic Python SDK it appears as a keyword argument:

```python
response = client.messages.create(
    model="claude-opus-5-6",
    max_tokens=16000,
    thinking={"type": "adaptive"},
    messages=[{"role": "user", "content": "Why might a date calculation fail at month end?"}],
)
```